`Anthropic.GoogleCloud` is both the package name and the namespace that C# code uses for Claude Models on Google Cloud (Anthropic managed), the Claude API operated by Anthropic and accessed through a Google Cloud project. The class inside it, currently in beta, is `AnthropicGoogleCloudClient`.

```bash
dotnet add package Anthropic.GoogleCloud
```
```csharp
using Anthropic.GoogleCloud;

var client = new AnthropicGoogleCloudClient();
```

Note the `Client` suffix on the class name, which the Python and TypeScript class `AnthropicGoogleCloud` does not have.